**Annotated log: one night of a scheduled multiagent job on Managed Agents**

The entries below come from a Claude Managed Agents deployment that runs on a schedule. Its agent is a coordinator that delegates to subagent threads. Deliveries can arrive in any order, so this log is sorted by each payload's `created_at`, the time the event occurred.

`deployment_run.started`: The schedule launched a run. Had an engineer started it manually, this line and the next would be missing, as manual runs produce no `deployment_run.*` events.

`deployment_run.succeeded`: It carries the same `data.deployment_run_id` as the line above. "Succeeded" means that the session now exists, not that the job is finished. The application fetches the deployment run, reads `session_id` and subscribes to the session's events. A `deployment_run.failed` here would mean no session, with `error.type` and `error.message` available on the fetched run.

`session.status_run_started`: Execution began. This type recurs whenever the session moves into `running`.

`session.thread_created`, twice: The coordinator opened one subagent thread, and the session's advisor was consulted. Both situations use this type.

`session.status_rescheduled`: A transient error occurred, and the session retries without intervention.

`session.updated`: A teammate renamed the session. Configuration changes are reported the same way.

`session.thread_terminated`: The subagent completed its work. Archiving the thread would send the same event, which exists for child threads only.

`session.outcome_evaluation_ended`: The outcome grader completed a single iteration.

`session.status_terminated`: The session is over, and this is also how the primary thread's end appears. The type alone does not indicate failure, because it covers completion and error alike, so the application fetches the session for its current state.